# Troubleshooting: errors from List Project Tag Values

This entry covers failed calls to `GET /v1/organizations/apps/project_tag_keys/{project_tag_key_id}/values`, part of the beta Claude Admin API for project tags for eligible Claude Enterprise organizations. Where the endpoint has its own error code, you find it at `error.details.error_code` in the response body.

**The response is `404`.** Check that the request carried `anthropic-beta: ce-project-tags-2026-10-09`, since leaving that header off produces a `404`. Hand-written HTTP calls have to set it themselves, while the SDKs and the `ant` CLI include it automatically. An organization without access to project tags receives a `404` as well.

**The response is `400` with `tag_key_not_list`.** The tag key has `allow_any_value` set to `true`. Values can't be listed for such a key. That remains so when the key used to be restricted to a list and still holds that list from before it was switched to allow any value.

**The first page works, and the second returns `400`.** Compare the query strings. The `page` parameter takes the `next_page` cursor from the previous response, and it has to be sent with the same `include_archived` and `prefix` as the request that produced the cursor. Dropping or changing either one yields `400`. The `page` value can be at most 48000 characters long.

**Another code appears.** The endpoint's own codes are these:

| `error.details.error_code` | HTTP status |
|---|---|
| `cmek_key_disabled` | 400 |
| `tag_key_not_list` | 400 |
| `sandbox_egress_restricted` | 403 |

The general HTTP errors that any method can return are possible too. Because a `400` has several causes, read the error code before choosing a fix.